Dana runs IT procurement for a county government that bought Claude access for its staff. The purchase covers three departments, each set up as its own organization, and she needs to decide how many people in each one get access. She had started tracking the split in a spreadsheet and wondered where the real numbers are entered.

In Claude for government, that place is the **Seats** page in the tenant admin portal. A tenant administrator uses it to divide each billing account's pool of purchased seats among the organizations that the account funds. A seat is what entitles one person to use Claude. If Dana is a tenant administrator, she opens the **Seats** page, finds the billing account, and enters each organization's share in the number fields under its name, then clicks that organization's **Save**.